Family historians using a genealogy app paste in conflicting census records and ask Claude who was related to whom. The reasoning takes a while, and the developer has been filling the gap with canned phrases such as "Dusting off the archives," which say nothing about the real work.

Claude Platform's thinking titles can replace the canned text. A thinking title is a short status line that says what Claude is working on. Titles stream while Claude thinks, so the app can show progress during long reasoning.

The feature is in beta, is available only on the Messages API, and works on Claude 4 and later models. The developer streams the request, sets `thinking.display` to `"titles"`, and sends the `thinking-display-titles-2026-12-01` beta with each request. Each new line that arrives becomes the text above the family tree.